Each new film production at a post-production house gets its own Slack channel, and a script adds Claude to it. The developer assumes that a failed call leaves nothing behind, whatever the status.

That assumption is wrong for the Claude Tag API, a beta for Claude Enterprise organizations only. A setup request has two steps: it sets the channel up and then applies its settings. A channel setup error means that the first step succeeded and the second didn't. Three codes in `error.details.error_code` report this, each with its own status:

| Code | Status |
| --- | --- |
| `slack_channel_set_up_settings_refused` | `400` |
| `slack_channel_set_up_environment_not_found` | `404` |
| `slack_channel_set_up_settings_conflict` | `409` |

The new channel's ID comes back in `error.details.slack_channel_id`. After the `409`, the overlapping change might have removed or replaced the channel, so the script shouldn't rely on that ID.